**Choosing a corner radius for an MCP App in Claude**

Rounded corners in an MCP App, an interactive interface inside a Claude conversation, can come from six values that the host client provides. For 4px, reference `border-radius-xs`, and for 6px, `border-radius-sm`. An 8px corner is `border-radius-md`, a 10px corner is `border-radius-lg`, and a 12px corner is `border-radius-xl`. The largest value, 9999px, belongs to `border-radius-full`. These CSS custom properties are the radius tokens among Claude's style variables. An 8px corner looks like this in CSS:

```css
border-radius: var(--border-radius-md);
```